**Why an Admin can't set up Inference hooks**

A person with the **Admin** role in claude.ai cannot configure Inference hooks, which send content to an AI security server for a verdict before Claude processes it. The setup has to be done by an **Owner** or the **Primary owner**, in an organization on Claude Enterprise, since no other kind of organization has the feature. What separates those two roles from Admin is a single permission that only they hold: `organization:manage`.